**Exercises: routes and connector URLs for a Claude Enterprise MCP tunnel**

Background: a tunnel lets claude.ai reach private Model Context Protocol (MCP) servers. Each tunnel has a tunnel domain, here `abc123.tunnel.anthropic.com`. The tunnel stack running in your network holds one route to each server.

**1. A route is named `docs` and the server's path is `/mcp`. Write the connector URL.**

The route name becomes a subdomain of the tunnel domain, and the path follows:

```
https://docs.abc123.tunnel.anthropic.com/mcp
```

**2. A second server, also at `/mcp`, gets a route named `wiki`. What changes?**

Only the subdomain changes, which gives `https://wiki.abc123.tunnel.anthropic.com/mcp`. You pick the route names yourself.

**3. Both URLs end in `/mcp`. How does each request find the right server?**

The proxy, `mcp-proxy`, compares the request's hostname with its routes. The matching route points to the server's internal URL, which can be HTTP or HTTPS.

**4. The `wiki` route targets an `http://` address. Since the connector URL starts with `https://`, is the whole trip encrypted?**

No. TLS covers the request from Anthropic as far as the proxy. Because this route uses `http://`, the last leg, between proxy and MCP server, is unencrypted.

**5. A developer wants the `docs` server available to a Messages API application. Does this tunnel handle that?**

It doesn't. The Claude Enterprise tunnel is for claude.ai. Reaching the server from the Messages API or from Claude Managed Agents requires setting up a separate MCP tunnel on Claude Platform.

**6. Can you check the URL from exercise 1 with `curl`?**

Only Claude can send requests to the tunnel domain, so the test has to be run from Claude.